# Review: a proposed Claude Tag rollout for a pilot channel

The proposal attaches a bundle (a set of access, such as credentials and repositories) to one Slack channel in Claude Tag, which is Claude in Slack, and sets these channel instructions:

```text
{{include:CLAUDE.md}}
Always cite the ticket number when using the tracker.
This week, summarize the release backlog.
```

**Line 1 won't work.** The custom instructions field is plain text with no include or template syntax, so Claude receives those braces literally. Grant the repository and have the requester name it. Its `CLAUDE.md` loads once the clone completes.

**Line 2 may belong in another layer.** Four layers of instruction can apply in a channel: custom instructions, bundle instructions, channel memory and the task prompt. If this rule should hold wherever the bundle applies, an Owner or Claude Tag admin can move it to the **Instructions** section of the bundle's page.

**Line 3 is a request.** It fits the task prompt, which is the requester's own message. Something the team wants kept can go into channel memory, which anyone in the channel writes by telling Claude to remember.

**The plan has no verification step.** Add these checks:

- The bundle's page lists the pilot channel under **Where it applies**.
- The channel's page shows the bundle as a row in its **Claude's access** table.
- A test task in the pilot channel uses the bundle's connections.
- The action appears in the connected service's audit log under your service account.